A legal operations manager has inherited a folder of stock replies. None says when it should be used or when anyone last checked it, and she wants a consistent standard.

Anthropic's Legal Productivity Plugin (knowledge-work-plugins repository) sets one out in its legal-response skill. Templates should be organized by category and maintained in the team's local settings, and each should have eight parts:

1. Category: the type of inquiry addressed
2. Template name: a descriptive identifier
3. Use case: when the template is appropriate
4. Escalation triggers: when it should not be used
5. Required variables: information customized for each use
6. Template body: the response text with variable placeholders
7. Follow-up actions: standard steps after sending
8. Last reviewed date: when it was last verified for accuracy

Location matters because the `/legal-response` command looks for templates in local settings, such as `legal.local.md` or a templates directory.